An IAM specialist is asked to create a role that the Claude apps gateway will assume to reach Amazon Bedrock, and she wants to know what to grant and what to hand back.

What she hands back is the role's ARN. It goes in `role_arn`, inside the Bedrock upstream's `assume_role` block in `gateway.yaml` (Claude Code v2.1.281 or later on the gateway). The value is an `arn:aws:iam::` ARN or an `arn:aws-us-gov:iam::` ARN, for example `arn:aws:iam::222222222222:role/claude-gateway-bedrock`.

What she grants is the set of Bedrock permissions the upstream needs, with `bedrock:CountTokens` among them. If the upstream sets `guardrail`, which applies a Bedrock guardrail to its inference requests, the role also needs `bedrock:ApplyGuardrail` on that guardrail.